**Running an agent through Claude Platform on AWS**

Connecting an agent to Claude Platform on AWS takes three things in the Claude Agent SDK: a variable that selects the provider, a workspace ID, and AWS credentials. The provider is selected with `CLAUDE_CODE_USE_ANTHROPIC_AWS=1`, and the workspace ID goes in `ANTHROPIC_AWS_WORKSPACE_ID`. AWS credentials are configured after those two are set. Amazon Bedrock also relies on AWS credentials, but it is a separate option with its own variable, `CLAUDE_CODE_USE_BEDROCK=1`.